Claude Cowork is an Anthropic product for handing work off to Claude while keeping the ability to steer it from anywhere. The pattern has three parts. You brief Claude on the task, you step away while Claude works on it, and you come back to results that are ready for your review. Example tasks include researching an account, answering an ad-hoc data question, and turning rough notes into a formatted campaign brief.